**Linked instructions that never load in Claude Code**

Looking up certain paths can contact a remote host named in the path, so Claude Code won't follow instruction symlinks that lead to them. The visible effect is that a linked `CLAUDE.md` or a linked entry in `.claude/rules/` contributes nothing to the session. Check whether the target is under `/Network`, under `/net`, or on a UNC share like `\\server\share`; Claude Code classes these as network paths. A `\\wsl$` target falls outside that class.